Mid-lesson, with students waiting, a substitute glances down at the plan to find an important note and cannot spot it among the paragraphs of script. How a plan from Claude keeps such notes visible matters to him.

Anthropic's k12-lesson-plan-creation skill (repository anthropics/k12-teacher-skills) has a block type for this in `lesson.json`, the file that holds a lesson's content: the `callout`. Its guide claude-artifact.md defines a `callout` as something the teacher has to find at a glance in the middle of a lesson. For that reason, in a Claude Doc it stands apart from the script around it as a block of its own, either a quote block or a one-cell table. The label sits in bold on the first line of that block.